Tomás is the only backend developer at a logistics startup, and security testing keeps slipping because it feels like a separate job with its own tools. He would like to ask for it in ordinary sentences while he works.

The NightVision plugin, listed in the Claude plugin marketplace, is meant for this. NightVision is a DAST (Dynamic Application Security Testing) and API Discovery platform, and according to the listing its plugin brings those security scanning capabilities directly into the development workflow. Through natural language, Tomás can do four kinds of work: configure scans, triage findings, discover APIs and set up CI/CD integrations.

To begin, he installs the NightVision CLI and authenticates with his API token. A request such as "Triage the results from my latest NightVision scan" then stands in for the triage step.